**How the tres-cost-basis skill divides per-asset results**

The TRES Finance plugin for Claude Code handles blockchain accounting workflows, and its tres-cost-basis skill covers cost basis calculation. Per-asset results come from the `assetBalance` GraphQL query, which returns one row per asset-wallet pair with a nested `costBasis` object. Once every page of that query has been fetched, the skill instructs Claude to sort the rows into two groups.

Group 1 contains the rows in which `costBasis` is not null, meaning a calculation produced data. These appear in a table with five columns: Asset, Wallet, Holdings, Cost Basis ($) and Realized P&L ($). Rows are ordered by the absolute value of realized P&L, largest first, so a large loss ranks above a small gain. Gains are marked in green or with "+", and losses in red or with "-".

Group 2 contains the rows in which `costBasis` is null and `calculatedBalance` != 0. Such an asset is held, yet no cost basis was calculated for it. The skill attributes this usually to missing fiat values, to an absence of transactions, or to the asset being unverified or spam. Claude is told to list these rows separately under a clear heading such as "Assets without cost basis data:", showing Asset, Wallet, Holdings and a note about the likely cause, for instance spam token, NFT or missing fiat.

Neither group is optional. The skill directs Claude to show both every time so that the user sees the complete picture.